The rule card in the Claude Cookbook's decomposed claims agent (August 9, 2026) is a condensed version of an underwriting manual, used as the system prompt for a Sonnet call that decides each claim. It caused the agent's one repeated error in the saved run. The Haiku subagents had reported what the decision needed, including that the unauthorized driver was the policyholder's son living at home. The card listed the relevant exclusion but omitted the exception the manual attaches to it, so Sonnet denied a claim that the full manual would have approved.